Does a custom Agent Skill run hidden code, move your data to an outside service, or carry instructions that tamper with Claude's safeguards? Claude Enterprise has an automated feature that looks for such signs in Skills that members upload or edit in claude.ai and Claude Cowork. It is called Skill content scanning, and the advice is to enable it wherever it is available. Reviewers still work through the manual review checklist afterward or alongside it, because the scan adds to that checklist and is no substitute for it.